Logging the server-assigned ID of the message that opened a Claude Managed Agents session takes a second call. The first call creates the session and persists whatever was passed in `initial_events`, but its response does not repeat those events, so their IDs cannot be read from it. Their absence there does not mean they were dropped. Passing the new session's ID to `sessions.events.list(session.id)` brings the seeded events back along with their IDs.